**How do I get Claude to use our firm's slide layouts when working with the finance plugins?**

Use this command, which Anthropic's open-source financial services plugins for Claude offer for that purpose:

```
/ppt-template
```

It teaches Claude your firm's branded PowerPoint layouts. To invoke it manually, type it in your session after you have added the plugins from the Financial Services marketplace, starting with the core financial analysis plugin.

The command is one of several ways to fit the plugins to your firm, since they are designed as starting points. The others are adding your terminology, processes, and formatting standards to skill files, swapping or adding MCP connectors for your data providers, and adjusting workflow instructions to match how your team does analysis.